**Decision guide: where to report a problem you found in Claude or in Anthropic's systems**

Anthropic keeps two separate public channels for reporting problems. The right one depends on what kind of problem you found.

**Is it a model safety issue in Claude?**

Send it to the Model Safety Disclosure Program, which Anthropic runs on HackerOne. This program takes reports of model safety issues in Claude, including these three kinds:

- Jailbreaks, meaning attempts that get the model past its safety behavior.
- Prompt injections, meaning planted instructions that steer the model away from what it was supposed to do.
- Harmful outputs, meaning dangerous content produced by Claude.

**Is it a security vulnerability?**

Follow Anthropic's Responsible Disclosure Policy instead. The policy contains a section titled "How to Submit a Report," and that section is where a researcher learns how to hand over the finding.

**Quick reference**

| What you found | Where it goes |
|---|---|
| A jailbreak of Claude | Model Safety Disclosure Program on HackerOne |
| A prompt injection against Claude | Model Safety Disclosure Program on HackerOne |
| A harmful output from Claude | Model Safety Disclosure Program on HackerOne |
| A security vulnerability | Responsible Disclosure Policy, "How to Submit a Report" |

The two names are easy to confuse because both contain the word "disclosure." The Model Safety Disclosure Program is the HackerOne program for safety issues in Claude. The Responsible Disclosure Policy is the document to read when reporting a security vulnerability to Anthropic.